An analytical chemist notices that some of his output never came straight off the detector. Software integrated the peaks first, using settings he chose. He wants the converted file to hold both the results and those settings.

The field classification guide of the instrument-data-to-allotrope skill (Bio-Research plugin, anthropics/knowledge-work-plugins) gives the rule for the Allotrope Simple Model (ASM). A value that results from an algorithm or processing method applied to raw data, such as peak integration or cell classification, goes in `processed-data-aggregate-document`. Its processing parameters go in `data-processing-document`. In the guide's hierarchy, each `processed-data-document` inside the aggregate holds a `data-processing-document` next to the processed results. His integrated peaks therefore sit in the processed branch, with the parameters of the method recorded beside them.